A wedding photographer has a couple emailing back and forth about a planning call, and the time they just proposed overlaps with a portrait session. She wants help answering, yet she wants control of her own calendar.

Scheduling is one category that the inbox-manager skill in Anthropic's Small Business plugin keeps for itself. Meeting requests, calendar back-and-forth, and agendas for something already booked are not handed to any other skill. Instead, inbox-manager drafts the scheduling reply according to its `reply_drafting.md` reference and names any calendar conflict, such as the overlap with the portrait session.

The skill tells Claude never to book, accept, or decline anything, so that a scheduling thread never leaves the owner's hands. Claude says that the reply is drafted and waiting, and the photographer decides what happens next.